**Reading a nightly job's log: five Plugins API responses explained**

The excerpt comes from a job that calls the Claude Enterprise Plugins API with an Enterprise Admin API key.

```
1 DELETE /v1/organizations/plugins/plugin_01Hq3vX8kZcN2mB7pR4tY9wL/installation_settings/organization -> 404
2 GET /v1/organizations/plugins/plugin_01Hq3vX8kZcN2mB7pR4tY9wL/shares -> 404
3 GET /v1/organizations/plugins/plugin_01Mr2wP7sU3aJ8vX5cY6nS9t/shares -> empty page
4 GET /v1/organizations/plugin_marketplaces/01VbNcMxZaSdFgHjKlQwErTy -> 400
5 GET /v1/organizations/plugin_marketplaces/marketplace_01Lp8uM5qS1yG6tV3aW4kQ7r -> 404
```

Line 1 targets an organization-owned plugin that the job had reset the night before. The plugin now inherits its marketplace's default and holds no organization-wide setting, and deleting a setting that a target does not hold returns `404`.

Line 2 asks the wrong endpoint about that same plugin. Shares, meaning the access an owner has given to others, belong to member-owned plugins. For an organization-owned plugin the job should read installation settings.

Line 3 concerns a member-owned plugin. If its owner has shared it with nobody, the list is empty, but the log omits `next_page`, and only a `null` there confirms that nothing follows. Iterating with the Python SDK avoids the question, because `for share in client.organization.plugins.shares.list("plugin_01Mr2wP7sU3aJ8vX5cY6nS9t"):` retrieves later pages itself.

Line 4 is a formatting bug: the job stripped the `marketplace_` prefix, and a `marketplace_id` without it is rejected with `400`.

Line 5 has a well-formed ID. With the prefix present, `404` has two possible causes: the ID resolves to nothing, or the marketplace belongs to a different organization. The status code alone does not tell them apart.